Greta buys two months of guitar strings at a time for her music store, yet she runs short about two weeks before each new shipment. Her distributor takes 14 days to deliver.

The inventory-planner skill in Anthropic's Small Business plugin sets its default reorder target at 60 days of cover plus the lead time, the days an order takes to arrive. Stock has to last from the day it lands until the next order lands, so leaving the lead time out runs the item short by exactly that many days every cycle.

The quantity is sized on the 28-day sales rate, meaning units per day over four weeks. At 5 sets a day, Greta's target is 74 days, or 370 sets. Claude then adjusts that figure for pack size, minimum order quantity and what is already on order.